A board game publisher's rules-lookup bot calls Claude through Microsoft Foundry. The founder asks the developer for the documents that say how the bot's data may be used, and the developer's first instinct is to forward Microsoft's terms alone.

That would be incomplete. Anthropic's data use terms apply to these calls under both hosting options, Hosted on Azure and Hosted on Anthropic, and they are found in two places:

- Commercial Terms of Service: https://www.anthropic.com/legal/commercial-terms
- Data Processing Addendum: https://www.anthropic.com/legal/data-processing-addendum

There is one exception. A company that negotiated an agreement with Anthropic covering Foundry should consult that agreement instead of these two documents, so the developer first asks whether the publisher has one. Microsoft's terms still belong in the reply, since they also apply to the publisher's use of Foundry.